One span per request sent is what the Anthropic Go SDK emits for tracing, so a call made with `client.Messages.New()` can be seen in an observability platform once the spans are sent there. The behavior depends on a step taken by the Go application itself: it has to register a tracer provider for OpenTelemetry, the tracing system that the SDK supports.